The finance portal at a design agency reports that one employee may spend $50,000 a month on Claude. The developer had printed the number from the response with a dollar sign in front of it.

The portal reads from the Spend Limits API, which serves Claude Enterprise organizations only. Every monetary value in that API is a string in minor units of the organization's billing currency, which means cents for USD. The value `"50000"` is therefore $500.00 USD. The fix is to parse the string as a decimal and divide by 100 before showing dollars. Binary floating-point should be avoided for large values, so in Python he reaches for `Decimal`:

```python
from decimal import Decimal

amount = "50000"
dollars = Decimal(amount) / 100
print(f"${dollars:.2f}")  # $500.00
```

The same conversion applies to `period_to_date_spend`, the member's spend so far in the current period.